A government department made up of several sub-agencies may want to divide seats and prepaid usage centrally while leaving user management to each sub-agency. That split is supported: administrators at the department level hand out the seats and the prepaid usage, and every sub-agency looks after its own users. Anthropic listed this among the features of Claude for Government on July 7, 2026.